**Q: I want models that work out on their own when thinking is worthwhile. Am I right that the `adaptive` flag in the Anthropic Terraform provider's model list is the one to check?**

Yes. In the `anthropic_models` data source, `items.capabilities.thinking.types.adaptive` reports whether a model accepts thinking with type 'adaptive', the mode in which the model decides whether and how much to think. The answer is in its read-only Boolean `supported`. This configuration lists the IDs of the models that accept it:

```hcl
data "anthropic_models" "all" {}

output "adaptive_models" {
  value = [for m in data.anthropic_models.all.items : m.id if m.capabilities.thinking.types.adaptive.supported]
}
```

The neighboring `enabled` attribute covers a different type, extended thinking with a caller-set `budget_tokens`.